**Where an MCP Inspector web load test runs**

A load test started in the MCP Inspector web client runs in the browser, not on the backend. The reason is that the connection being inspected lives in the tab, together with its transport, OAuth tokens, headers and negotiated era. As a result, every call crosses the browser-to-backend hop, and the page records each call in the monitoring sidebar. Reported latencies include both. Close the sidebar to get figures that measure the server rather than the page.